A session list that shows no hint of a pause can be confusing when you have just paused an agent on a self-hosted Claude Managed Agents server. The server's console may label the agent itself **Paused**, or **Pausing…** while the pause is in progress, and at the same time display its sessions as **Idle**. Read the pause state from the agent's label rather than from the session labels.